The folder named after your Anthropic organization ID, inside a Google Cloud bucket for customer-owned storage in Enterprise Frontier Safeguards (beta), is one to leave alone. Don't change, move, or delete the objects in it, and don't add objects to it. One exception exists: your team's response files, which belong under `review-responses/` within that folder.